`runner.add_tools()` and `runner.remove_tools()` are called from inside the loop of an Anthropic Python SDK tool runner created with the `inline-tools-2026-09-15` beta. In this pattern, `get_time` and `find_free_slots` are `@beta_tool` functions and `calendar` is your application's own object. The slot-finding tool is added when the calendar connects and removed, by object or by name, when it disconnects.

```py
runner = client.beta.messages.tool_runner(
    max_tokens=1024,
    model="claude-sonnet-5-6",
    betas=["inline-tools-2026-09-15"],
    tools=[get_time],
    messages=[{"role": "user", "content": "Find a slot for a 30 minute call with Sam next week."}],
)
for message in runner:
    if calendar.just_connected():
        runner.add_tools(find_free_slots)
    if calendar.just_disconnected():
        runner.remove_tools(find_free_slots)  # or by name: "find_free_slots"
```